A freelancer is about to quote a fixed price for a wedding-planner app whose assistant would call Claude from Swift through Apple's Foundation Models framework. He plans to write the integration once, freeze it, and reserve no hours for upkeep.

The quote should allow for change. The piece that connects the two is Claude for Foundation Models, a Swift package whose status on the Claude API is beta. It is built against the server-side language model API that the Foundation Models framework gained in the OS 27 betas, and APIs might change while the beta lasts. Code that compiles today could need adjusting later in that period.

The surrounding toolchain is prerelease as well. Building requires Xcode 27 (beta), and the app runs on iOS 27, macOS 27, visionOS 27, or watchOS 27, each of them in beta.